**Claude sets its own `Authorization` header for `ghcr.io`, and it vanished once a Claude Tag allow entry covered that host. Bug?**

It's expected behavior. Agent Proxy, the proxy that applies a Bundle's domain entries, decrypts requests to the hosts of an allow entry. For some Anthropic and GitHub hosts, `ghcr.io` among them, it also removes an `Authorization` header that Claude sets itself. The decryption has a wider effect too: it breaks client certificates and certificate pinning, so tools that rely on either can fail once an allow entry covers their host. Before adding an allow entry through the Claude Tag API (beta, available only to Claude Enterprise organizations), check whether tools that already reach the host use a client certificate, pinning or a self-set `Authorization` header.